**Claude Code GitHub Action: checklist for unanswered `@claude` comments**

The Claude Code GitHub Action lets you mention `@claude` in a pull request or issue comment to have Claude analyze code or make changes. When a mention gets no response, check these points:

- The GitHub App is installed on the repository.
- Workflows are enabled for the repository.
- The API key or OAuth token is set in the repository's secrets.
- The person who commented has write access to the repository. Some exceptions apply to who can trigger runs.